**Q: Can I bring my own HTTP client to Anthropic's Rust SDK, or hand it the `reqwest::Client` I've already configured?**

Both are possible in the `anthropic` crate (public beta), through different Cargo features. To pass in your own `reqwest::Client`, or to configure the default client with reqwest 0.13's own types, enable `reqwest-0_13`.

The default HTTP client itself comes from the `reqwest` feature. On its own that feature includes no TLS, and each TLS feature (`rustls`, `rustls-no-provider`, `native-tls`) switches it on, so a default install already has it through `rustls`. If you build without `reqwest`, the crate has no default HTTP client, and you must supply one through the `transport` module.